**Planning a move from Amazon Bedrock to Microsoft Foundry, maybe Google Cloud. Would we lose context editing?**

You would keep it on any of them. Context editing, which selectively clears tool results or thinking blocks from a growing conversation history, is available through the Messages API on these platforms:

- Claude API
- Amazon Bedrock
- Amazon Bedrock (bedrock-runtime)
- Claude Platform on AWS
- Claude Models on Google Cloud (Anthropic managed)
- Claude Models on Google Cloud (Google managed)
- Microsoft Foundry

The status is beta on each one, for all models, and the required beta header is `context-management-2025-06-27`. Both Google Cloud variants are covered, so the choice between Anthropic managed and Google managed doesn't change availability.